# Comparison: the two reporting tags of the Zoom Contact Center API

Zoom's Contact Center API has two tags, or endpoint groups, devoted to reports. Both are listed in the Contact Center reference of the partner-built Zoom plugin for Claude, kept in the `anthropics/knowledge-work-plugins` repository.

| | Reports V2(CX Analytics) | Reports(Legacy Reports) |
|---|---|---|
| Operations | 11 | 7 |
| Methods | GET only | GET only |
| Breakdown | 8 historical datasets, 2 historical logs, 1 operation logs | 3 agent reports, 4 historical reports |

**How Reports V2 organizes its datasets.** One prefix, `/contact_center/analytics/dataset/historical/`, is followed by a dataset name. Two names start with agent (`agent_performance`, `agent_timecard`), three more end in performance (`flow_performance`, `outbound_dialer_performance`, `queue_performance`), and the remaining three are `disposition`, `engagement` and `expert_assist`.

**How the legacy tag organizes its reports.** It uses two prefixes. Under `/contact_center/analytics/agents/` sit `leg_metrics`, `status_history` and `time_sheets`, whose operation IDs are `listAgentLegMetric`, `listAgentStatusHistory` and `listAgentTimeSheet`. Four more paths sit under `/contact_center/analytics/historical/`:

| Path suffix | Report | Operation ID |
|---|---|---|
| `details/metrics` | Historical detail reports | `listHistoricalDetailMetric` |
| `queues/metrics` | Historical queue reports | `listHistoricalQueueMetric` |
| `queues/agents/metrics` | Historical agent reports by queue | `listQueueAgentsMetrics` |
| `queues/{queueId}/agents/metrics` | A queue's agents reports | `listQueueAgentMetric` |

The position of the word `historical` separates the two families. In a Reports V2 dataset path it follows `analytics/dataset/`, and in a legacy historical path it comes directly after `analytics/`.